Yusuf gave up his role in the Model Context Protocol (MCP) project when a startup consumed his schedule. Things have settled, and he would like to come back. He wonders whether he still has his old permissions or must be brought on from scratch like a newcomer.

His situation is emeritus status, defined in SEP-2148, MCP Contributor Ladder (created 2026-01-15, status Final). Contributors move to emeritus status as the last step of stepping down. An emeritus contributor is recognized for past contributions but has no ongoing responsibilities or privileges, so nothing is expected of Yusuf while he is away, and he should not expect his former privileges to be active. Coming back is possible: emeritus contributors may return to active status with abbreviated re-onboarding. SEP-2148 is a historical record of the design as accepted, without later changes.